**Glossary: versioning terms for Claude Managed Agents agents (Java SDK)**

These entries cover Claude Managed Agents as reached through the beta namespace of the Anthropic Java SDK, `client.beta()`.

**Agent.** A persistent object that holds a model, a system prompt and tools. It is created once with `client.beta().agents().create(...)` and afterwards referenced by `agent.id()`.

**Version.** One state of an agent's configuration. The agent object is immutable per version, so a version that already exists has no edit operation. A developer who wants different behavior updates the agent and receives a further version.

**Update.** A call to `client.beta().agents().update(...)`. What triggers a new version is an update that changes the agent. Swapping in a different system prompt is one such change.

**Supplied version.** The value of `agent.version()` on the object that the program held before the update. It goes into the update params.

**New version.** The value of `version()` on the object that `update` returns. The two appear side by side here:

```java
var updatedAgent = client.beta().agents().update(agent.id(), AgentUpdateParams.builder()
    .version(agent.version())   // supplied version
    .system("You are a helpful coding agent. Always write tests.")
    .build());
System.out.println("New version: " + updatedAgent.version());   // new version
```

Printing `agent.version()` after the call would only repeat the number that was sent in.

**Version list.** The set of all versions of one agent, requested with the agent ID. `autoPager()` makes the result usable in a `for` loop, and each entry exposes `version()` and its update time, `updatedAt()`:

```java
for (var version : client.beta().agents().versions().list(agent.id()).autoPager()) {
    System.out.println("Version " + version.version() + ": " + version.updatedAt());
}
```